**I assumed vendor-check in Anthropic's legal plugin only pulls contracts that are currently in force from our contract system. Correct?**

It looks for more than that. When a CLM (Contract Lifecycle Management system) is connected, the vendor-check skill in Anthropic's Legal Productivity Plugin searches for active agreements, for agreements that expired in the last 3 years, for agreements in negotiation or pending signature, and for amendments and addenda. If a CRM is connected, the skill also searches for the vendor or account record. There it looks for the account status and relationship type, any associated opportunities or deals, and contact information for the vendor's legal or contracts team. Both searches depend on the system being connected.